Security precautions for Claude's computer use tool respond to risks that standard API features don't share and that grow once the desktop interacts with the internet. Three recommended measures concern the environment. Run in a dedicated virtual machine or container with minimal privileges to prevent direct system attacks or accidents. Keep sensitive data, such as account login information, away from the model to prevent information theft. Restrict internet access to an allowlist of domains to reduce exposure to malicious content.